A consultancy builds the same event-ticketing FAQ bot for three clients, one on AWS, one on Google Cloud and one on Microsoft's platform. The lead developer wants to test how hard Claude should work in each deployment and asks whether that testing is available, and out of beta, everywhere.

Comparing effort levels, meaning sending one prompt at every level of the setting that controls Claude's token spend, is a stable feature on all of these platforms:

- Claude API
- Amazon Bedrock
- Amazon Bedrock (bedrock-runtime)
- Claude Platform on AWS
- Claude Models on Google Cloud (Anthropic managed)
- Claude Models on Google Cloud (Google managed)
- Microsoft Foundry

The feature is also eligible for ZDR (zero data retention), with restrictions applying to Covered Models. Available levels still differ by model, so each client's sweep should include only the levels its model supports.